Lucía builds an assistant for a hotel chain. Answering one question means looking up dozens of bookings through her own function, and every lookup is another trip through the model.

Programmatic tool calling on the Claude developer platform addresses this. As the Building blocks README in Anthropic's `anthropics/cwc-workshops` repository describes it, the developer marks one of her own tools with `allowed_callers`. Claude can then write one piece of Python that calls the tool many times from the code execution sandbox, instead of making a model trip per call.

Lucía's process still does the lookups, because the calls reach it as ordinary `tool_use` blocks, many at once. Only what the script prints goes back to the model. The request needs a code execution tool of version `20260120` or later. A working demonstration ships with the workshop:

```bash
python 02_programmatic_tools.py
```